A developer who wants Claude to reason after tool results usually has nothing extra to switch on. Managed Agents configures adaptive thinking for its agents, so reasoning between calls is always active there. The Messages API includes the behavior by default within adaptive thinking, although Claude Opus 4.5 and Claude Haiku 4.5 need the deprecated extended thinking plus a beta to get it. In both products, the feature is called interleaved thinking.